An IT engineer at a chip design company asks which agent she has to deploy to laptops to record Claude Code conversations, and whether the record will show every file touched on the disk. The answers are none and no.

For Compliance API local sessions in Claude Enterprise organizations, Anthropic records each conversation server-side as its requests reach the Claude API. Nothing gets installed on the device, and nothing is gathered beyond the requests the client already sends.

That design also sets the boundary. A transcript shows what Claude was asked to do and what it returned, not what occurred on the machine. File and network activity appears only through tool calls and tool results. If a file's text was sent in a tool result, a reviewer can see it via `GET /v1/compliance/apps/sessions/local/{session_id}/messages`. Local files that the session never sent are not captured.